Oren's dashboard prints "on" or "off" for every Claude add-on setting that changes, and it crashed when one browser-related change arrived as a nested object. The two extension updates in the Claude Compliance API have different value shapes. Both appear in the `updates` array of a `ClaudeOrganizationSettingsUpdated` activity from `GET /v1/compliance/activities`. `browser_extension_settings` records a change to the organization's browser extension setting, and its `current_value` and `previous_value` are maps with values of unknown type, or null. `is_desktop_extension_allowlist_enabled` records a change to the desktop extension allowlist setting, and its values are booleans or null:

```json
{"type": "is_desktop_extension_allowlist_enabled", "previous_value": false, "current_value": true}
```

Oren's fix is to branch on `type` first, print on or off for the desktop entry, and compare the two maps key by key for the browser entry.